# One engine behind every Claude Code surface

Claude Code, Anthropic's agentic coding tool, can be reached in several places, each called a *surface*. There are five: the Terminal CLI, the VS Code extension, the JetBrains extension, the Desktop app, and the Web. Every one of them connects to the same underlying Claude Code engine.

This shared engine matters in practice because a repository's configuration follows it from surface to surface. Three kinds of configuration work across all five:

- **CLAUDE.md files.** `CLAUDE.md` is a markdown file in the project root that Claude Code reads at the start of every session. It holds coding standards, architecture decisions, preferred libraries, and review checklists.
- **Settings**, which customize Claude Code for a workflow.
- **MCP servers.** The Model Context Protocol (MCP) is an open standard for connecting AI tools to external data sources such as Google Drive, Jira, or Slack.

Consider a repository whose `CLAUDE.md` names the team's preferred testing library. A developer working in JetBrains and a colleague working in the terminal both get a Claude Code that reads that instruction.

The five surfaces are not the edge of the product. Claude Code also integrates with three other kinds of workflow: CI/CD, chat, and the browser. The browser case shows how these integrations are matched to tasks. When the job is to debug a live web application, the best option is the Chrome integration.